**The `schema` option on `agent()`**

`schema` is an option on the `agent()` call, which spawns one subagent in a Claude Code dynamic workflow script. With it, the subagent returns JSON matching the given shape instead of prose:

```javascript
const found = await agent('List every .ts file under src/routes/.', {
  schema: { type: 'object', required: ['files'], properties: { files: { type: 'array', items: { type: 'string' } } } },
})
```

Claude Code checks the schema before starting the subagent. If it can prove the schema contradicts itself, the call fails with an error naming the contradiction and the subagent never starts. A `required` key that `additionalProperties: false` rules out is one provable contradiction.